**Q: Surely Claude makes the final approve-or-reject call in the Cookbook's content policy enforcement pipeline? I'm worried about getting different verdicts on reruns.**

Claude never decides the verdict there. In "Content policy enforcement with Claude", Claude compiles the written policy into rules and extracts typed fields from content, and a separate rule engine makes the decision. That engine is `engine.py`, about 200 lines of Python, written as a pure function of `(rules, fields, context)` with no model call and no I/O. The same inputs always produce the same verdict, so two identical pieces of content can never be judged differently by it. It is also the part that a compliance team can unit-test. You call it like this:

```python
from engine import evaluate
evaluate(rules, fields, context)
```